Pinning a package version and approving a consent dialog once still leave a gap for Model Context Protocol (MCP) servers. Neither measure covers the tool catalog, the names and descriptions that the model reads as instructions and where a server can hide directives. A server is able to alter those definitions silently after your approval, since installation does not freeze them. Such an after-approval change is known as a rug pull.